# Smoke-testing a runner image for Claude Code self-hosted environments

A self-hosted environment is a setup in which Claude Code cloud sessions run on a runner image that your organization builds and maintains. The feature is in public beta on Team and Enterprise plans.

A new image should prove itself in a test environment before it reaches production. A script drives one complete session there in four moves: it creates a session, reads Claude's reply, sends a follow-up, and reads the second reply. Run from CI, this loop is a smoke test for the runner image, for git access, and for any custom tools, and it happens before the change is promoted.

Reading the replies relies on a Claude Code Stop hook, a command that runs when Claude finishes a turn. The hook gets JSON on stdin, and the `last_assistant_message` field in it holds the final assistant message. A capture hook on the runner appends that text to `$E2E_REPLY_DIR/<session_id>.txt`, where `E2E_REPLY_DIR` is a directory you choose. The test driver reads that file and needs no call to the Anthropic API to see the reply.

Since the reply lands in a local file, the recipe makes two assumptions. The environment and a runner must already be set up, and the CI job must start the runner process on the same host as the test script. Test runners on separate infrastructure are a different case, handled as remote test runners.

The follow-up step uses this command:

```bash
claude -p "<message>" --cloud <session_id> --output-format json
```

It posts a user event to the existing session and exits. The script then waits on the same reply file it watched for the first turn, which the hook writes to once the follow-up turn completes.